**Troubleshooting: AI writes our code quickly, but the process around it lags**

**Symptom.** Your team now uses AI to produce code far faster than before, while documentation, testing and approvals work the way they always did.

**Cause.** This is the mismatch that Claude Academy's AI-native SDLC playbook addresses: coding speed has jumped, and the surrounding software development lifecycle (SDLC) processes have not kept pace. Check three places.

**1. Knowledge gets written down late.** In a traditional Build stage, tests and code are handwritten and documentation follows the main development. In the AI-native Build stage, AI generates both tests and code, and institutional knowledge is maintained in CLAUDE.md files and skills that are versioned and machine-readable. The related plays are "The CLAUDE.md" and "Skills as institutional knowledge." Build also has "Claude Code plan mode as the default starting point."

**2. Quality is checked only between stages.** QA gates at stage boundaries belong to the traditional Test stage. The AI-native version weaves continuous evals (evaluations) through implementation. The Test play to start with is "Give Claude a feedback loop."

**3. Rules are applied unevenly.** Governance that lives in review cycles is often inconsistent. The AI-native Deploy stage enforces it while the AI acts, using hooks as gates for approval. The play is "Hooks as approval gates."

**Where to begin.** All five plays named above have no prerequisites, so any of them can come first. The sixth play without prerequisites, "Capture as intent.md," belongs to the Plan stage.